Claude Opus 5.5, Claude Opus 5, Claude Opus 4.8, Claude Sonnet 5.6, Claude Sonnet 5.5 and Claude Haiku 5.5 support task budgets on every platform that offers the feature. Task budgets are a Messages API beta that gives Claude an advisory token allowance for an agentic loop. The platforms are the Claude API, Claude Platform on AWS, Claude Models on Google Cloud (Anthropic managed and Google managed) and Microsoft Foundry (hosted on Anthropic and hosted on Azure).